Helen, an office manager, has been typing "please be extra thorough" at the top of her messages to Claude. She would prefer a proper control, and she wants to know what level is normal before she moves it.

The effort selector in the Claude app sets how much thinking Claude applies to a response. It is available for Claude Fable 5.2, Haiku 5.5, Sonnet 5.5, Opus 5.5, Fable 5.1, Opus 5, Sonnet 5, Fable 5, Opus 4.7, Opus 4.6 and Sonnet 4.6. With one of those models selected, Helen does the following:

1. Click the model name next to the send button.
2. Click "Effort."
3. Choose a level.

Each model has its own recommended effort level, marked "Default" in the menu. That label shows Helen the baseline for her model and where to return after experimenting.